**Q: If Claude finds my prospect through Prospector, I'll still get lead scores and conversation starters like I do for our existing contacts, won't I?**

You won't. Prospector, which the Common Room contact-research skill uses for people not in your workspace, has no activity, no scores and no Spark (Common Room's research on a person's background, influence and persona). For someone found only there, the skill skips Steps 2–5: fetching contact properties, reading Spark, assessing account context and picking conversation angles. It produces a shorter "Not in Common Room" output, which lists only the person and company fields that were returned and offers to save the person as a contact.